Oleg's open-source library has a thorough README that explains the setup and architecture. He wants Claude Code to be able to consult it, and his first idea is to copy the whole text into his project instructions, which would leave him with two versions to maintain.

He can point to the document instead. In CLAUDE.md, the Markdown file in the project root that Claude Code reads automatically at each session start, existing project documentation is referenced by writing the @ symbol followed by the file path:

```markdown
## README.md

Please read if you need more info: @README.md
```

The same form works for other documentation in the project that Oleg wants Claude to reference: an @ symbol, then the path of that file.